Reading a transcript from her tutoring platform, Farah finds the same long block of instructions three times. The model loaded it once, and a teacher then typed the shortcut for it twice more.

Her agent supports Agent Skills, where activating a skill delivers its `SKILL.md` instructions into the conversation context. An agent can deduplicate activations by tracking which skills have been activated in the current session. If the model or the user attempts to load a skill that is already in context, the agent can skip the re-injection, so the same instructions don't appear multiple times in the conversation.

Farah keeps a per-session record of activated skill names. She checks it on both paths, the model's call to `activate_skill` and a user's `/skill-name` command, and injects nothing when that skill's instructions are still in context.